Searching editor autocomplete for `tool_choice` turned up nothing for a developer adding Claude to a school's PHP gradebook plugin. A teammate writing the district's Go reporting service hit the same wall. Both wanted the setting that controls whether Claude must call a tool.

The parameter exists, but its spelling changes with the SDK language. The Claude API name, also used in Python, is `tool_choice`. The Java and PHP SDKs call it `toolChoice`, with a lowercase first letter. The C# and Go SDKs call it `ToolChoice`, capitalized.

The PHP developer uses `toolChoice` and the Go developer uses `ToolChoice`. The four options are `auto`, `any`, `tool` and `none`. The two that force a call, `any` and `tool`, work on Claude Opus 5, while several models, including Claude Opus 5.6 and Claude Sonnet 5.6, reject them with a 400 error.